**Eighteen tools, grouped by name**

Eighteen tools can be sorted by the prefixes of their names. Eight begin with `applicant_`: `applicant_status_get`, `applicant_list`, `applicant_get`, `applicant_timeline_get`, `applicant_aml_case_get`, `applicant_fraud_network_list`, `applicant_create_individual` and `applicant_create_company`. Three begin with `verification_`: `verification_level_list`, `verification_level_get` and `verification_link_create`. Two pairs follow, `questionnaire_list` with `questionnaire_get` and `transaction_get` with `transaction_list`. The remaining three are `vasp_list`, `how_to_sumsub` and `feedback`. Together they form the complete tool list shown for Sumsub in the Claude marketplace on claude.com.